**Test plan: an async event loop paired with the Claude Managed Agents session tool runner (Python)**

Under test is a Python app with two concurrent parts: the SDK's session tool runner (`client.beta.sessions.events.tool_runner`, beta namespace), which executes allowed custom tool calls, and the app's own event loop, which asks `approve(event)` about paused calls.

**Case A: a paused custom tool call.** Feed the loop an `agent.custom_tool_use` event whose `evaluated_permission` is `"ask"`. Expect the loop to send a `user.tool_confirmation`, the same treatment that paused `agent.tool_use` and `agent.mcp_tool_use` events receive. Also assert that the loop never invokes the tool function, since execution belongs to the runner.

**Case B: the agent uses `auto`.** Repeat case A with the permission policy set to `{"type": "auto"}`. The confirmation branch is still needed. When `auto` reaches no determination, the call arrives marked `"ask"` and waits, as it does under `always_ask`.

**Case C: a denied call.** Make `approve()` return false and check that the tool body did not run. If it ran, look at the installed `anthropic` version first. An older runner can run a denied call, and the latest SDK is the one to use.

**Case D: a slow approver or tool.** Let the approval wait on keyboard input. Neither `approve()` nor an async tool may block, so the blocking part goes through `asyncio.to_thread`:

```python
async def approve(event) -> bool:
    answer = await asyncio.to_thread(input, "Allow this call? [y/n] ")
    return answer == "y"
```

With an async `approve()`, the loop has to `await` it.

**Case E: an interrupted stream.** Run two variants, one where the SSE stream raises an error and one where it simply ends mid-turn with no error. In both, expect the loop to open the stream again and to continue until it reads the status event that ends the turn.